Saving a Claude Files API file to disk from C# takes four steps: request the file by ID, open the response body as a stream, create the destination file, and copy the bytes across. In the Anthropic C# SDK the first two are `client.Files.Download` and `ReadAsStream()`. With SDK 12.41.0 or later, no beta header is involved. The variable `client` is an `AnthropicClient`.

```csharp
using var download = await client.Files.Download("file_011CNha8iCJcU1wXNR6q4V8w");
await using Stream body = await download.ReadAsStream();
await using FileStream target = File.Create("output.csv");
await body.CopyToAsync(target);
```